An instructor preparing a workshop on agents reads the sample financial forecast in the Chief of Staff agent example, part of the Claude Agent SDK recipes in Anthropic's claude-cookbooks repository. He expects a student to ask where a reader should go with a follow-up question, such as a hiring scenario that the report on the made-up company TechStart Inc does not cover.

The report, `Q2_2024_Financial_Forecast.md`, answers this in its closing note: "This report was generated using current financial data and company metrics. For detailed analysis or specific scenarios, consult with the financial-analyst agent." The forecast itself gives an overview of cash, risks and recommendations, and it sends deeper questions elsewhere. The instructor can show students that last line and explain that the report names the financial-analyst agent as the one to consult for detailed analysis or specific scenarios.